All outbound traffic from a film-subtitle cleanup tool passes through a small gateway that forwards only listed URL paths. Feature-length subtitle files sometimes turn out larger than expected, so the developer wants to size them before asking Claude Sonnet 5.6 for edits and needs the exact path to list.

The path on the Claude API is `/v1/messages/count_tokens`, the token counting endpoint. It accepts the inputs used to create a message, including system prompts and tools, and responds with an estimate in this shape:

```json
{ "input_tokens": 2188 }
```

Its rate limits are independent of message creation, so the checks use none of the editing calls' allowance. Any `cache_control` blocks are accepted, but no prompt caching occurs during a count.

The same path is where token counting's data handling status applies. `/v1/messages/count_tokens` is HIPAA eligible and eligible for zero data retention, the latter with restrictions for Covered Models.